The "quality not checked" label marks a latency result from a Claude API project that has no eval, meaning no test showing that answer quality held. Timings under this label indicate directions only, and the change is never called a win, because no change is safe for answers until checked. Shipping such a change remains the user's decision. If they ask for the diff, the label travels with it, with the report, and with any commit message.